**My teammate's `/sandbox` panel in Claude Code has a "No sandbox" choice and mine doesn't. Is my install broken?**

Probably not. The **No sandbox** option on the **Mode** tab can disappear when both of these are true: an administrator has turned on the `allowManagedDomainsOnly` setting, and you enabled Bash sandboxing in your user settings file, `~/.claude/settings.json`.

To restore the option, open `~/.claude/settings.json` and remove the `sandbox.enabled` key, which looks like this:

```json
{
  "sandbox": {
    "enabled": true
  }
}
```

The change reaches beyond the current project. Any other project that relies on that file for sandboxing will have it turned off as well.